Picture a Claude app built entirely in Python on a machine with no `bun` and no `node`. Its eval can still follow the Claude API skill, with the runner written in Python and nothing new installed. Compatibility comes from the files on disk:

```
baseline/  or  v<N>/
results.jsonl
traces/<id>_rep<k>.json
errors.jsonl
```

Directory names must match `baseline` or `v<N>` exactly. The fields follow the skill's schema reference, `shared/evals/report/SCHEMA.md`.